**Best signal that Anthropic has stopped writing to our EFS bucket?**

*We run customer-owned storage on Amazon S3 and want to catch an outage ourselves. What should we actually watch?*

Watch the bucket's contents. While you send requests, look for new objects under `slab/` or `safeguards-data/slab/`. That is the way to notice a failure of a customer-owned Amazon S3 bucket in Enterprise Frontier Safeguards (EFS, in beta). The Admin API fields `healthy` (whether the latest check passed) and `last_checked_at` (when it ran) shouldn't be your only signal. If Anthropic's daily check reaches no result, those fields stay as they were, and `healthy` can still read `true` for a bucket that no longer works.